**Starting Claude Code so that Discord messages come through**

QA engineer Beatrix has her Discord bot in the team server, the plugin installed and the token saved. She launched Claude Code the usual way, with plain `claude`, and wants messages to the bot to land in her session.

Her Discord plugin is a Claude Code channel: an MCP server that pushes events into a running session, available in research preview. Two steps switch it on. First she exits Claude Code and restarts with the channel flag:

```bash
claude --channels plugin:discord@claude-plugins-official
```

Then she reconnects the plugin's MCP server at the Claude Code prompt, which starts it with her token:

```
/mcp reconnect plugin:discord:discord
```

When it starts, Claude Code prints `Reconnected to plugin:discord:discord`. Beatrix can now DM the bot to begin pairing her account.